**We'd like to keep beta components out of our stack, and we send Claude API requests over a custom transport. Is skipping the SDK tool runner reasonable?**

Yes, both are valid reasons. The tool runner, which automates calling the API, running tools and returning results, is in beta and is the default for custom-tool agents. A manual loop fits when you want to own the entire cycle, in three situations:

- You need control the runner doesn't expose, such as a custom transport, request shapes the SDK cannot build, or per-token streaming on SDKs whose runner lacks it.
- You prefer not to take the beta dependency.
- Your control flow doesn't fit the runner's per-turn hooks, for example interleaving unrelated work mid-loop.

Error interception and result modification are already covered by the runner.